A finance-minded product manager asks her team how much the company's Claude Agent SDK assistant saves by reusing repeated prompt content. The team's report has a single column, `input_tokens`, which cannot answer the question.

The SDK uses prompt caching automatically, and its usage object reports cache activity in two further fields. `cache_creation_input_tokens` counts tokens used to create new cache entries; these are charged at a higher rate than standard input tokens. `cache_read_input_tokens` counts tokens read from entries that already exist; these are charged at a reduced rate.

The team should add both as their own columns, separate from `input_tokens`. Because the three kinds of token are priced differently, lumping them together hides both the extra cost of writing to the cache and the savings from reading it. Both fields exist in the TypeScript and Python SDKs.